Guessing at a value, the developer of a courier-dispatch assistant put the company's own domain into the audience of the tokens her server sends to `auth.claude.com`, Anthropic's authorization server. The app uses Linked billing (beta), so courier firms pay for Claude usage through their own Claude organization.

Those tokens are client assertions, short-lived JWTs from her identity provider that prove a request comes from the app. Their `aud` claim must hold exactly the app's **Expected audience**. To see it, she selects the identity provider and match settings on the **Client authentication** tab in the Claude Console and clicks **Save**, after which the tab displays the value.

Expiry needs attention too. An assertion's lifetime should be short and within the issuer's maximum lifetime, 1 hour by default, because an intercepted assertion can be used until it expires.